**Briefing: entry points for Zoom Rooms locations and tags**

Claude's Zoom plugin, kept in the anthropics/knowledge-work-plugins repository, helps plan, build and debug Zoom integrations. Its rest-api skill includes `rooms.md`, an endpoint inventory for the Zoom Rooms API meant for discovering endpoints. All paths are relative to `https://api.zoom.us/v2`.

Among the file's endpoint groups, Zoom Rooms Location is listed with 10 operations, Zoom Rooms Tags with 7, and Zoom Rooms Devices with only 2. The word "tag" has two senses in the file: the groups themselves are OpenAPI tags, and the Zoom Rooms Tags group manages tags that can be assigned to Zoom Rooms.

The location and tag groups share a pattern at their top level, where one collection path handles both listing and creation. Each call also has an operation ID, the name given to it in Zoom's OpenAPI document.

- Locations: `GET /rooms/locations` lists Zoom Room locations and is named `listZRLocations`. `POST /rooms/locations` adds a location and is named `addAZRLocation`.
- Tags: `GET /rooms/tags` lists all Zoom Room tags and is named `listZoomRoomTags`. `POST /rooms/tags` creates a new Zoom Rooms tag and is named `createZoomRoomTag`.

One operation links the two groups. `PATCH /rooms/locations/{locationId}/tags`, named `AssignTagsToZoomRoomsByLocationID`, has a location path but is counted under Zoom Rooms Tags, and it assigns tags to Zoom Rooms by location ID.

Developers should take the exact scopes for each call from its Zoom API Hub operation page, since scopes are defined per operation.